**Rerun or restart after a file changes during a Claude Code read**

Claude Code has two recoveries for a file that changed in the middle of being read. Output from `claude plugin validate` calls for rerunning that same command. In every other context, restarting the session is the fix. The message behind both cases is `<file>: changed while it was read`, where `<file>` stands for the file concerned.